**Q: I've cloned Agent Battle and set my variables. How do I get the Minecraft server and bot going, and how long should I wait?**

Launch Claude Code with the flag below, which lets the setup's shell steps run without a y/n prompt for each one:

```bash
claude --permission-mode acceptEdits
```

At the prompt, type `/cwc-setup`. Claude installs dependencies, starts your local Minecraft server and bot, connects the bot to the event relay, and fixes machine problems such as Java, npm, ports, PEP-668 and stale processes. Setup ends with `▸ ready`. The README for this Anthropic workshop puts it at about 90 seconds on a cold first run and about 25 seconds afterward.

Without Claude Code, run `./setup.sh`. It is the same script, but you troubleshoot it yourself.